**Name attributes on `claude_code.skill_activated`**

On `claude_code.skill_activated`, the OpenTelemetry event Claude Code logs when a skill is invoked, `skill.name` holds the skill's name. For user-defined skills and third-party plugin skills it holds the placeholder `"custom_skill"` unless `OTEL_LOG_TOOL_DETAILS=1`. When a plugin provides the skill, `plugin.name` (the owning plugin) and `marketplace.name` (where that plugin was installed from) appear only if that variable is set or the plugin is from an official marketplace.

```bash
export OTEL_LOG_TOOL_DETAILS=1
```